Conversational kickoff suits two kinds of Claude Managed Agents session. The first is the interactive job, such as a chat surface or human-in-the-loop steering. The second is the job that answers a stream of questions or requests. In both, it replaces the outcome, which is a kickoff with a rubric that the harness grades for one checkable deliverable. Individual answers in a stream do not each get an outcome.